The portfolio that Claude built for a wedding photographer looks right, but she has no web address to put on her business cards. She has never published a site and does not want to handle code.

Claude can connect to Netlify through her Netlify connector, take the code of her artifact (the HTML page Claude created), and deploy it as a live website, with no coding required on her end. Claude can also explain how to update the site later. In the same conversation she sends:

```
Using the code from my portfolio artifact, I want to create a real site. Use my Netlify connector to create a new site project and deploy this as a live website. Give me the URL once it's live, and explain how I can update the site later if I want to make changes.
```